**Q: When I continued a Claude Security scan, Claude Code asked me to approve a git command. That's expected, right?**

It is. When the stopped scan's `scan-meta.json` holds a `revision.commit`, the Claude Security plugin's continue-scan recipe checks that the repository is still at the scanned commit. Claude runs this from the `scanRoot` of the scan's `Workflow` call:

```
GIT_TERMINAL_PROMPT=0 git rev-parse HEAD
```

Run from that folder, the command reads the same git settings as the script that recorded the commit. When `pwd` does not print that folder, Claude adds `-C '<the call's scanRoot>'` to the command. Claude Code may ask for your approval at that point, and the recipe describes that prompt as expected.